**How long until the prompt cache expires in VS Code?**

A Claude Code conversation's prompt cache lasts five minutes or one hour, and the VS Code extension tracks an estimate of the time remaining. Every response that uses the cache restarts the timer. Apart from compaction, cache-invalidating actions leave the timer running as before, so remaining time alone does not show that the cached content still matches. This countdown is the prompt cache clock, a clock icon that belongs to the chat panel's prompt box.